A tabletop role-playing toolkit generates everything from tavern names to whole campaign plots. Its designer has sketched a dropdown for how much work Claude should put in, and the Java developer needs to know how many entries it can have and what each maps to.

The matching Claude API setting is effort. The Java SDK defines five constants on `OutputConfig.Effort`: `LOW`, `MEDIUM`, `HIGH`, `XHIGH` and `MAX`. A five-entry dropdown maps to them one to one.

```java
import com.anthropic.models.messages.OutputConfig;

List<OutputConfig.Effort> levels = List.of(
    OutputConfig.Effort.LOW, OutputConfig.Effort.MEDIUM,
    OutputConfig.Effort.HIGH, OutputConfig.Effort.XHIGH,
    OutputConfig.Effort.MAX);

OutputConfig output = OutputConfig.builder()
    .effort(levels.get(choice))
    .build();
```

The result goes to `.outputConfig(output)` on the `MessageCreateParams` builder. One combination to avoid: Claude Opus 5 returns a 400 when `XHIGH` or `MAX` is sent together with `ThinkingConfigDisabled`.